**Which display mode value means the side panel?**

A developer who wants an MCP App view beside the conversation in Claude, on the web or in Claude Desktop, might reach for a mode called `sidebar`. No such mode exists in the MCP Apps SDK, and a view's script that lists or requests it gets an invalid params error. Both the side panel and full screen correspond to `fullscreen`. The values that the SDK does define are `pip`, `fullscreen`, and `inline`. The modes that Claude offers a view appear in `hostContext.availableDisplayModes`, where Claude lists `inline` and `fullscreen`, or only `inline` where views can't leave the conversation.